# Worked example: where does a Claude Managed Agent's information live?

Priya is planning an agent on Claude Managed Agents for a team that reviews suspicious orders. She lists four kinds of information and finds a Claude Cookbook recipe for each.

**Order records to search.** The records are in MongoDB Atlas, so she opens "Fraud Review Agent with MongoDB Atlas and Claude Managed Agents" (June 2026). There Atlas plays three roles for the agent: retrieval engine, graph store and system of record. The recipe gives three credential-safe ways to connect, and it presents four retrieval patterns as building blocks she can lift into her own project:

1. vector search
2. full-text search
3. reciprocal rank fusion
4. `$graphLookup`

**Review decisions.** A second database is unnecessary if she follows the same recipe, because its human-in-the-loop agent records decisions and an append-only audit trail in that same cluster.

**Reviewer preferences.** One reviewer likes short summaries and should not have to say so each time. "Build agents that remember your users" (April 2026) gives a Managed Agent a Memory store, through which it learns users' preferences and remembers them across multiple interactions.

**Weekly CSV exports.** For these, Priya has two April 2026 recipes. "Build a data analyst agent with Claude Managed Agents" mounts the file in a sandboxed environment and produces a narrative HTML report with interactive charts. "Build a Slack data analyst bot with Claude Managed Agents" answers a mention that carries a CSV with an analysis report in the thread. Since her team will ask follow-up questions in Slack, she picks the bot, which handles multi-turn follow-ups on the same session.